**My job runs in stages. How do I tell Claude that stage one is through?**

*Hi all, first agent project! I answered my slow custom tool with `status: "running"` on the Messages API. Now there's partial news, but the work isn't over.*

Send a progress update. That is a late result, meaning a `tool_result` block sent after the call's first one, which again has `status: "running"`. Reuse the ID of the original call and put the news in `content`:

```json
{ "type": "tool_result", "tool_use_id": "toolu_01", "content": "Stage 1 finished. Stage 2 is running.", "status": "running" }
```

The call stays open afterward. Keep the `status` field on this block, because a result without it is final and ends the call. This is part of async tools, which Claude Opus 4.8 and newer models support with no beta header of their own.